Proxy first, tunnel client second: that is the startup order for the replacement Compose project when a Claude Enterprise MCP tunnel on Docker Compose is changed without a gap. You confirm that the new proxy has logged `mcp-proxy listening` before its tunnel client is started at all. With the replacement project's name in `NEW`, this line starts the `mcp-proxy` service alone and shows what it logged:

```bash
docker compose -p "$NEW" up -d mcp-proxy && sleep 5 && docker compose -p "$NEW" logs mcp-proxy
```